Asked to name the group that will oversee the company's AI program, a chief of staff at a department store is unsure who deserves a seat. Anthropic's Enterprise AI Transformation Guide for Retail says successful change management begins with a steering committee representing critical business functions and decision-making authority. It names five kinds of member and what each contributes. The CEO or another C-suite sponsor can remove organizational obstacles. Functional leaders understand operational realities. Technology executives grasp implementation requirements. Finance representatives track ROI (return on investment) and manage budgets. Legal or compliance leaders can establish governance frameworks. The chief of staff can check the invitation list against those five roles and fill any that are empty.